What does an agent know about a code review skill before anyone asks for a review? In a Claude Managed Agents cloud session that mounts the repository through a `github_repository` resource, it can see what the skill is called, how it is described and where it sits in the sandbox. A request that matches the skill prompts the agent to open the skill's own material: any bundled scripts or resources, and the file named `SKILL.md`.